After a podcast network changed the model name in its episode-tagging config file, every request came back with a 400 error. The job asks Claude to answer without reasoning first, and the old setting no longer matched the new model.

On the Messages API, that reasoning is called thinking, and it is turned off through `thinking.type`. Two values exist: `"disabled"`, which Claude Haiku 5.5 accepts, and `"between_tools"`, which is for Claude Sonnet 5.5. Any given model accepts one of them or neither.

The Models API reports which case applies. Before sending a request, retrieve the model and read `capabilities.thinking.types`. Each value there has a `supported` flag, and a request that uses a value flagged `false` is rejected with a 400 error. When both flags are `false`, the model can't have thinking turned off, and `low` effort is the way to get faster answers.